**Disks to protect in a self-hosted Agent Proxy setup**

The self-hosted Agent Proxy (public beta), which Claude Code self-hosted runners route traffic through, keeps its keys and any stored secrets on its VM's disk, so that VM needs protection. The same care extends to two other kinds of machine. Runner disks, and the disks of the orchestrator used for on-demand runners, can contain the environment secret or the code and transcripts of other sessions.